**Transient report codes in marketplace validation**

These report codes, returned by marketplace validation in the Plugins API for Claude Enterprise organizations, signal transient conditions. An identical request to `validate_repository` or `validate_archive` might succeed later:

* `marketplace_host_rate_limited`
* `marketplace_host_server_error`
* `marketplace_host_timeout`
* `marketplace_host_unreachable`
* `marketplace_repo_access_denied`
* `marketplace_sync_transient_fetch_budget_exhausted`
* `marketplace_validate_network_error`
* `marketplace_validate_deadline_exceeded`

The final code is usually transient, not always. It appears in `manifest_error_code` when a validation does not finish within 120 seconds.